A platform team hosts the Claude apps gateway in one AWS account, while Amazon Bedrock lives in another. Their stopgap was to copy a long-lived access key between the accounts, and they want to stop.

Setting `assume_role` on the Bedrock upstream in `gateway.yaml` replaces that key. The gateway uses its own AWS identity only to call `sts:AssumeRole` on a role the team names, which can be in a different account. Every Bedrock request from that upstream is signed with the one-hour credentials STS returns, so no long-lived access key crosses accounts.

Two conditions apply. The gateway must run Claude Code v2.1.281 or later, and an earlier one refuses to start when it finds the key. The upstream also needs SigV4 source credentials: with `assume_role` set beside `aws_bearer_token`, the gateway refuses to start.